**I run a small nonprofit and was going to pitch AI to my staff as a way to run with fewer people. Would RAINN's CTO agree with that approach?**

He advises against it. When Anthropic asked William Bondurant, CTO of RAINN (the Rape, Abuse & Incest National Network), what he would tell nonprofit leaders adopting AI for mission-critical work, his first piece of advice was not to let headlines convince you that AI is just about cutting headcount. His warning was direct: "If you approach it that way internally, you'll lose your team." He recommends approaching AI as automation that frees your people to do more of what they are trained to do, which he called a different conversation.